**Problem-first improvement of a Messages API agent**

Problem-first improvement is the recommended approach for an agent that uses tools with Anthropic's Messages API: begin with the problem that bothers the developer or the users most, then apply the fix that suits it. Each problem has its own fixes. Incorrect tool calls call for clearer tool descriptions, an eval (a test of the calls) and strict tool use. Long waits call for parallel tool calls and streaming. High cost calls for measuring input tokens, caching tool definitions and programmatic tool calling.